**Train/test split in eval hill-climbing**

The train/test split is the default way to divide eval cases when hill-climbing a Claude-powered app, meaning changing the app round by round to move its score on a fixed eval. Train holds the cases whose transcripts the analyzer reads each round; the analyzer is the role that studies failures and proposes changes. Test holds all remaining cases. Both slices are scored every round, but the analyzer never opens test transcripts. The test score selects the winning round and serves as the headline number.